Fifteen seconds after submitting a Google Cloud KMS key in claude.ai, an Owner at a landscape design studio still sees no result and wonders whether the page froze. She also wants to know whether last year's work is now covered.

On Claude Enterprise, adding a customer-managed encryption key (CMEK) starts a check that can take up to 30 seconds, so waiting is normal. It ends in one of two messages. **Encryption key configured.** means success, and she clicks **Done**. **The encryption key couldn't be added.** means she has to find the cause and retry.

Once configured, the key protects data written from then on, so it doesn't reach back to last year's work. She should tell users which features changed. The key can't be removed or replaced afterward, and Anthropic can't recover the protected data if it is deleted.